After copying his old browser work into Claude Desktop, a civil engineer looks for the soil reports he uploaded last spring. His own conversations and projects arrived, but the reports did not. He remembers putting them in a project that a teammate had created.

That explains the gap. The Claude for Government Web import copies a user's own conversations and projects from the retired web app, and it is not a complete record of that user's web app data. Files that a user added to a colleague's project are one example of what it leaves out, and other data can be omitted too. The engineer and his agency should not treat the imported copy as everything he did in Claude for Government Web. If a legal hold or records request covers the web app, the agency contacts its Anthropic representative.